**Isn't first-party Claude tracing only for single requests?**

*My understanding was that OTel on the Claude API covers request-and-response calls, and that agent sessions are out of scope. Have I got that right?*

That understanding leaves out half of the coverage. On the Claude API, two APIs have the OpenTelemetry (OTel) status "Available":

| API | Status | Models |
| --- | --- | --- |
| Messages API | Available | All models |
| Managed Agents | Available | All models |

A span is one step in a trace. For a Managed Agents session, you get a span for each Sessions API request and a turn span, named `anthropic.session.turn`, for each agent turn. Neither API restricts tracing to particular Claude models. This two-API coverage describes the Claude API. Some platforms, such as Amazon Bedrock and Microsoft Foundry, list only the Messages API.